An operations manager at a dog-boarding booking site left her administration terminal open overnight. This morning `ant organization:users list` answers with 401, although she changed nothing.

The admin token that she exported to `ANTHROPIC_AUTH_TOKEN` is short-lived, and nothing renews it inside that variable. The `ant` CLI fix has two steps, tried in order.

First, rerun the export, which gets a new token if the old one has expired:

```bash
export ANTHROPIC_AUTH_TOKEN=$(ant auth print-credentials \
  --profile admin --access-token)
```

Second, if requests still return 401, sign in again and then repeat the export above:

```bash
ant auth login --profile admin --admin
```

That second step must use the same `ant auth login` command as the original sign-in. Had she signed in with `--scope "org:admin"` in place of `--admin`, she would use that form again.